**Is there a way to look through Chilean government tenders from inside Claude?**

Yes. Masnet is a plugin listed in the Claude marketplace for working with Chile's public procurement from Claude. It lets you search and evaluate Mercado Público tenders, called licitaciones in Spanish. You can also cite the tender documents, known as the bases, and put questions to KIM, which is Masnet's document assistant. For the commercial side, the plugin lets you check market prices and purchase orders. Its marketplace listing is written in Spanish and sums up the purpose as "Compras públicas de Chile desde Claude", meaning Chile's public purchasing from Claude.